**The supplier RFQ package from supplier-quote-request**

The supplier RFQ (request for quote) package built by Claude for Manufacturing's supplier-quote-request skill holds the cover request, the technical package at the verified revision, quantities and the demand picture, the buyer's delivery requirements (first article date, production schedule), quality clauses, commercial terms, and the response schedule with the mandated bid format. It is a controlled document, so it uses the plant's own template and never the house style. It appears in the reply between delimiters even if a file copy is saved:

```
=== SUPPLIER RFQ PACKAGE — SENDABLE ===
…what the supplier receives, and nothing else…
=== END ===
```